**How the MCP Inspector handles credentials in logged traffic**

Credentials get different treatment depending on where they occur in the MCP Inspector web client's logs. Credential query parameters in a URL, webhook signing secrets and truncated JSON bodies are dropped at capture and are unrecoverable. Credential values in HTTP headers and bodies are retained as sent but displayed as `••••••••`, and exported copies are redacted. Protocol and Console, by contrast, otherwise display traffic unaltered. To see a masked value on the Network tab, use the **Reveal** toggle of that body or that headers table.